The `multiagent` block on a Claude Managed Agents (beta) agent configures how multiple agents, subagents and threads are coordinated:

```
multiagent: {type: "multiagent_20261001", subagents: {...}, workflows: {type: "enabled"}}
```

It is accompanied by a line in the system prompt for runs, which says when to start a workflow run. Sessions of such an agent involve session threads and cross-posted tool confirmations, and client code should expect both.